**Two routes to one service account membership**

A service account's membership in a workspace can be created from either end, and the result is identical. Starting from the workspace, the call is `POST /workspaces/{workspace_id}/service_accounts`. Starting from the service account, the call is `POST /v1/organizations/service_accounts/{service_account_id}/workspaces`. Because both produce the same membership, there is no need to call both for one pairing. The service-account-side version is the Claude API beta method called Add Workspace To Service Account.